**How to monitor and reduce risk detection spend in self-hosted Claude Managed Agents**

In self-hosted Claude Managed Agents, risk detection runs checks in which a model reviews agent sessions, and those reviews cost money. An administrator can follow the steps below to see that cost and bring it down.

1. **Read the latest cost.** Open the **Risk detection** page. Administrators see there what the last completed check cost.

2. **Work out what the figure covers.** If the last completed check was the very first one, it reviewed sessions from the previous 28 days. A later check is a daily one, and its scope is the sessions that were created or changed since the check before it. Avoid treating the cost of the first check as a typical daily figure, since the two kinds of check cover different sets of sessions.

3. **Narrow the agents under review.** When the cost is higher than you want, select fewer agents to review. Agent selection is a control available to administrators.

4. **Look again after the next check.** The page reports on the last completed check, so wait for another daily check to finish before judging the effect of your change.

5. **Know the ceiling.** Checks stop when they reach a daily spend limit of $2,000 USD. That amount is measured at list prices.